# Decision guide: can a parameter recover the missing content?

A transcript from the Claude Compliance API's local session messages endpoint (`GET /v1/compliance/apps/sessions/local/{local_session_id}/messages`) can hold less than the original session did. Identify the gap before repeating the request.

**Shortened text in a tool result: often yes.** `tool_result_max_bytes` caps each text item inside a `tool_result` block at 10000 bytes by default. Send `-1` to ask for the server maximum, approximately 1 MiB.

**A shortened tool input: often yes.** `tool_use_input_max_bytes` works the same way for tool-use inputs, with the same default. Both parameters cut on a code-point boundary, clamp larger values to the server maximum and do not accept `0`.

```
GET /v1/compliance/apps/sessions/local/{local_session_id}/messages?tool_result_max_bytes=-1&tool_use_input_max_bytes=-1
```

**Non-text items in a tool result: no.** The block's `content` is text only. Omitted items set `truncated` to true and leave an in-band item-count marker. The block still reports `name`, `tool_use_id` and `is_error`.

**A `text` block with `truncated: true`: no parameter raises its bound.** The flag has four possible causes:

- The text reached the server's fixed per-string bound of approximately 1 MiB.
- Ancillary content, such as citations, was left out.
- The block stands in for a non-text block whose content is not shown.
- The block is an explanatory marker inserted by the server, with its text in square brackets.

**Extended thinking, tool definitions and the system prompt: never included.** Extended-thinking content and the request's `tools[]` definitions do not appear. Neither does the `system` field, though a presence-only marker message shows that it was set. Project-level instructions such as CLAUDE.md files do appear, as a user-role context block.